**Q: IT put `forceLoginGatewayUrl` in our managed settings. I still have my old API key and a claude.ai login on this laptop. Won't Claude Code just keep using those?**

Not on version 2.1.265 or later. Claude Code 2.1.265 (September 8, 2026) changed machines that have `forceLoginGatewayUrl` in managed settings so that they are Claude apps gateway sessions from startup. A leftover claude.ai login or API key on such a machine is not used.

The release described this as matching how `forceLoginMethod: "gateway"` behaves. So the presence of `forceLoginGatewayUrl` in managed settings is enough to make your session a gateway session as soon as Claude Code launches. `claude --version` tells you which version your laptop has.